Changes of host, manager or user name in a Zoom Video SDK session each have an override in the Zoom plugin's Linux `BotDelegate` example, placed under the comment "Host/manager events". A host change supplies two arguments, a user helper and a user, to `onUserHostChanged`. Manager and name changes supply the user alone, to `onUserManagerChanged` and `onUserNameChanged` respectively.

```cpp
virtual void onUserHostChanged(IZoomVideoSDKUserHelper* pUserHelper,
                              IZoomVideoSDKUser* pUser) override;
virtual void onUserManagerChanged(IZoomVideoSDKUser* pUser) override;
virtual void onUserNameChanged(IZoomVideoSDKUser* pUser) override;
```